**A coworker and I graded the same Claude outputs by hand and disagreed on a bunch of them. Is that just normal noise?**

Treat it as a sign that the success criteria are ambiguous. The test for an eval case is whether two independent domain experts, shown the same output, would agree on pass versus fail. If you both know the domain and still split, those cases don't meet it.

Criteria that leave room for reasonable disagreement, with "write a *good* summary" as the classic example, produce scores that reflect the grader's opinion as much as the model's capability. Go through the cases where you differed, find the part of the criteria that each of you read differently, and rewrite it until you reach the same verdict independently.